"Remove Widget" takes a custom Claude for iOS widget off your Home Screen. Touch and hold the widget, tap "Remove Widget," then tap "Remove." The widget is not deleted by this action, and its scheduled task may not stop. Custom widgets are those you ask Claude to build in a chat for iPhone or iPad, in beta on the Pro, Max, and Ultra plans.